**Q: I'm new to Claude Code. Could someone show me how a real CLAUDE.md is laid out?**

Claude Academy's AI-native SDLC playbook has an example written for the repo of an insurer's customer portal. CLAUDE.md is the context file Claude reads at the start of every session, and this one is markdown with a title and four headed sections of short bullets: Commands, Conventions, Architecture, and Things Claude gets wrong. Here it is shortened to one bullet per heading:

```markdown
# Claims portal
## Commands
- Build: make build
## Conventions
- Every endpoint needs a test in claims-api/tests.
## Architecture
- Only claims-api talks to claims-core. The portal never calls it.
## Things Claude gets wrong
- Do not bump dependency versions; the platform team owns them.
```

In it, `claims-api` is the portal's backend and `claims-core` is the older internal system holding the claims.